**Q: Experienced with webhooks elsewhere, new to them here. What does Claude Managed Agents cover, and do they matter if we host the sandbox ourselves?**

The feature has four parts that will feel familiar. You register a webhook endpoint. You verify deliveries with HMAC signature verification, HMAC being a keyed hash used to authenticate a message. There is a set of supported event types, so check that the event you care about is among them. Finally, delivery semantics are defined, and your handler should be written against those rather than against habits carried over from another provider.

Webhooks do matter for self-hosting. Self-hosted sandboxes in Claude Managed Agents support webhook-driven wake, in which a webhook is the trigger for waking on your side.